Platform support for offering Enterprise Frontier Safeguards (EFS) to customers spans five platforms, each in beta: the Claude API, Amazon Bedrock (bedrock-runtime), Claude Platform on AWS, Claude Models on Google Cloud (Anthropic managed) and Claude Models on Google Cloud (Google managed). EFS keeps customers' safety data in a bucket that you or they hold. Two platforms take a different route. Amazon Bedrock has a dedicated guide for applying and setting up EFS, and Claude Models on Google Cloud (Google managed) has setup steps of its own that replace the standard ones.